**Q: The rule set I got for Tres Finance has a swap rule where the income account and the expense account are identical. That's a copy-paste mistake, isn't it?**

It is intentional. The tres-erp-rule-suggestions skill in the TRES Finance plugin defines clearing rules, used for tags such as SWAP and BRIDGE, as symmetric: they set both `income_account` and `expense_account` to the same account. The skill's own example in `rules.json`, the file that holds an organization's approved rules, shows the shape:

```json
{
  "name": "Clearing",
  "conditions": {
    "tags": ["SWAP", "BRIDGE", "INTERNAL TRANSFER"]
  },
  "accounts": {
    "income_account": "131",
    "expense_account": "131"
  },
  "is_ignore": false
}
```

Account `131` appears in both fields by design.